The enablement date of Access Transparency, for a Claude Platform organization or workspace, is the point to treat as the start of reliable coverage. The feature logs human access to customer content by Anthropic personnel. Coverage may not be immediate, since a delay of up to 2 hours can pass between enablement and content being covered. Content that was already in the retention window might generate events when someone accesses it, but Anthropic offers no guarantee for anything written before the feature was enabled.